**Porting our Python worker for a self-hosted Claude Managed Agents environment to TypeScript. In Python I cancel an asyncio task to stop it. What's the equivalent?**

Use an `AbortController`. The worker is the process that polls Anthropic's work queue and executes tools on your infrastructure. In TypeScript you pass it `signal: ctrl.signal` and abort the controller on SIGTERM and SIGINT. The environment key goes to the client as `authToken` and to the worker as `environmentKey`. `.run()` loops until it is cancelled.

```typescript
import Anthropic from "@anthropic-ai/sdk";
import { EnvironmentWorker } from "@anthropic-ai/sdk/helpers/beta/environments";

const environmentKey = process.env.ANTHROPIC_ENVIRONMENT_KEY!;
const environmentId = process.env.ANTHROPIC_ENVIRONMENT_ID!;
const client = new Anthropic({ authToken: environmentKey });
const ctrl = new AbortController();
process.once("SIGTERM", () => ctrl.abort());
process.once("SIGINT", () => ctrl.abort());

await new EnvironmentWorker({
  client,
  environmentId,
  environmentKey,
  workdir: "/workspace",
  signal: ctrl.signal
}).run();
```

The TypeScript SDK helpers need Node.js 22+.